An operations lead at a marketing agency has finished labeling the team's Claude projects with cost codes. A few weeks later the finance director asks which codes account for the largest share of spending, and he needs to know where to look.

In Claude Enterprise, the answer is under Usage > Spend by project. That is where spend groups by project tag, the beta feature announced on November 6, 2026, that attaches a charge code or client-matter number to a project. Grouped by a tag such as `cost_code`, the view lists each cost code with its share of spend. He should tell the director what the figures leave out: work outside a project, spend from before the tags were set, and products that tags don't cover, such as Claude in Chrome.